**Q: Can you show me what an "improved" prompt looks like in an eval? I'm curious whether one added sentence could even show up in the numbers.**

Claude Academy's illustrative prompt evaluation example does exactly that. Prompt v1 only says "Please answer the user's question:" followed by the question, and its responses average 7.66 on a grader's 1 to 10 scale. Prompt v2 adds one instruction after the `{question}` placeholder in the Python template:

```python
prompt = f"""
Please answer the user's question:

{question}

Answer the question with ample detail
"""
```

Run through the same evaluation process, v2 averages 8.7, which indicates that the extra guidance helped Claude give better responses. These scores are illustrative, so measure any such change on your own dataset of sample inputs.